# How to set up dependencies for Bedrock and Google Cloud clients in the Anthropic Python SDK

This procedure prepares one Python environment to reach Claude through both Amazon Bedrock and Google Cloud.

1. **Start from the base package.** `pip install anthropic` provides all six platform classes: `AnthropicVertex`, `AnthropicBedrockMantle`, `AnthropicBedrock`, `AnthropicAWS`, `AnthropicGoogleCloud` and `AnthropicFoundry`. Five of them need extra dependencies as well. The exception is `AnthropicFoundry`, the Microsoft Foundry client.

2. **Add Bedrock support once.** A single extra serves both Bedrock classes:

   ```bash
   pip install "anthropic[bedrock]"
   ```

   Import `AnthropicBedrockMantle` when the target is the `bedrock-mantle` endpoint. Import `AnthropicBedrock` when the code uses the `InvokeModel` API on `bedrock-runtime`.

3. **Add the extra for your Google Cloud offering.** Google Cloud has two offerings with separate extras:

   ```bash
   # Claude Models on Google Cloud (Google managed)
   pip install "anthropic[vertex]"

   # Claude Models on Google Cloud (Anthropic managed)
   pip install "anthropic[google_cloud]"
   ```

   The Google managed offering uses `AnthropicVertex`, and the Anthropic managed offering uses `AnthropicGoogleCloud`.

4. **Supply a workspace ID for the Anthropic managed offering.** `AnthropicGoogleCloud` is a beta client. Either pass `workspace_id` when constructing it, or define `ANTHROPIC_GOOGLE_CLOUD_WORKSPACE_ID` in the environment.

5. **Import from `anthropic`.** The import source is the same whichever extras were installed. An application that uses `bedrock-mantle` and the Anthropic managed Google Cloud offering begins with:

   ```python
   from anthropic import AnthropicBedrockMantle, AnthropicGoogleCloud
   ```